**Is it the code or the credentials?**

After a deployment to EKS, a hiking-trail summarizer stops getting answers from the Claude API. The release touched both application code and the Pod spec, so the developer wants to test sign-in by itself.

The pod uses Workload Identity Federation (WIF), which exchanges its projected service-account token for an access token. That exchange can be run with curl from inside the pod, with no SDK involved:

```bash
JWT=$(cat "$ANTHROPIC_IDENTITY_TOKEN_FILE")

curl -sS https://api.anthropic.com/v1/oauth/token \
  -H "content-type: application/json" \
  -d @- <<JSON
{
  "grant_type": "urn:ietf:params:oauth:grant-type:jwt-bearer",
  "assertion": "$JWT",
  "federation_rule_id": "$ANTHROPIC_FEDERATION_RULE_ID",
  "organization_id": "$ANTHROPIC_ORGANIZATION_ID",
  "service_account_id": "$ANTHROPIC_SERVICE_ACCOUNT_ID",
  "workspace_id": "$ANTHROPIC_WORKSPACE_ID"
}
JSON
```

The file's contents travel as `assertion`. A working setup returns an `access_token` that starts with `sk-ant-oat01-` and an `expires_in` value in seconds. A rejection is an opaque `401` `authentication_error`, and the deny reason appears on the Claude Console's authentication history page.